**Memo to a gateway team: what self-hosted Claude Managed Agents needs from your proxy**

Our self-hosted Claude Managed Agents servers will soon send their model calls through your model gateway, the service that sits between the servers and the models. Please make the three changes below before we restart the servers.

1. **Forward the thinking fields.** In Claude API requests, pass along the whole `anthropic-beta` header, not a filtered part of it, and the `thinking.block_binding` request field. Models depend on these two to keep their earlier thinking.
2. **Relay streams immediately.** Send each streamed reply on as it arrives. Long replies can fail otherwise.
3. **Limit caching breakpoints.** The number of `cache_control` breakpoints that the gateway may add depends on how a server is configured:

| Server's `inference.provider` | Breakpoints the gateway may add |
| --- | --- |
| `anthropic` (the default) | None |
| `gateway` | At most one |

Going over the limit can make some turns fail.

Tell us when item 1 is live, because one of our own changes waits on it. Our servers that use the `gateway` provider with `inference.gateway.format` set to `anthropic-messages` keep a model's earlier thinking through this setting:

```yaml
inference:
  thinking_binding: true
```

We set `inference.thinking_binding` to `true` only after we have checked that `anthropic-beta` and `thinking.block_binding` both get through the gateway. If we turn it on while either one is dropped, turns can fail.